**Q: What does the recording wrapper class in the Zoom plugin's Windows example offer, and what does its header need?**

The class is `RecordingManager`, from the Zoom Video SDK cloud recording example in Anthropic's knowledge-work-plugins repository. Its constructor takes an `IZoomVideoSDK*`. It exposes four control methods, two status methods, and `OnRecordingStatus()`, which is called from the delegate, the class that receives SDK callbacks. The header includes `<windows.h>` and `zoom_video_sdk_interface.h` and uses the `USING_ZOOM_VIDEO_SDK_NAMESPACE` macro:

```cpp
#pragma once
#include <windows.h>
#include "zoom_video_sdk_interface.h"

USING_ZOOM_VIDEO_SDK_NAMESPACE

class RecordingManager {
public:
    RecordingManager(IZoomVideoSDK* sdk);
    
    // Recording control
    bool StartRecording();
    bool StopRecording();
    bool PauseRecording();
    bool ResumeRecording();
    
    // Status
    bool CanStartRecording();
    bool IsRecording() const { return m_isRecording; }
    
    // Called from delegate
    void OnRecordingStatus(RecordingStatus status,
                           IZoomVideoSDKRecordingConsentHandler* handler);
    
private:
    IZoomVideoSDK* m_sdk;
    IZoomVideoSDKRecordingHelper* m_recordingHelper;
    bool m_isRecording;
};
```